The config file of a podcast show-notes generator carries a comment: "tested all depth settings, this one wins." The test was done on Claude Fable 5. Now the team is upgrading to Claude Fable 5.1 and intends to carry the value over unchanged.

The setting in question is effort, the main control over the balance of intelligence, latency, and cost, with levels `low`, `medium`, `high`, `xhigh`, and `max`. The names are the same on both models, but a given name does not correspond to the same amount of thinking across models. A result measured on Claude Fable 5 therefore doesn't settle which level is right on Claude Fable 5.1.

The team should repeat the sweep: start at the default `high` on Claude Fable 5.1, run the same episode transcripts through each other level, and score them with the same evals before updating that config value.